**Wouldn't it contaminate my results if one model reads the eval transcripts while a different one is being scored?**

It's a permitted setup. A hillclimb of a Claude app involves two roles. The model under test is the one your app runs and the eval scores. The diagnosing model reads the transcripts and proposes changes. They don't have to be the same model, and handing diagnosis to a stronger one is often worth it.

Within the `/claude-api hillclimb` workflow this is a free choice unless you object, so speak up if you want a single model in both roles. Either way, the result that counts at the end is the test-set delta versus the starting point.